Get Plugin Version is an endpoint of the Plugins API, which is part of the Claude API and is available only to Claude Enterprise organizations (not those with HIPAA readiness enabled). It retrieves a single version of a Plugin and returns it as a `PluginVersion` object. The caller either identifies the version by its ID or asks for the Plugin's newest version. The HTTP method is `GET`:

```
GET /v1/organizations/plugins/{plugin_id}/versions/{version}
```